**Why an MCP server may receive placeholder text instead of an API key**

An MCP server shared through a repository can end up with the characters `${ROOMS_API_KEY}` as its API key. That happens when the teammate who started Claude Code never set the environment variable `ROOMS_API_KEY`. With the variable set, the outcome differs: at session start, Claude Code swaps in the variable's value, and the server receives the real key. Both results come from the same variable reference in the `env` field of the project's `.mcp.json` file:

```json
"env": { "ROOMS_API_KEY": "${ROOMS_API_KEY}" }
```